**`model` accepts an ID or a line and is checked once**

`model` in the Claude Tag API (beta, Claude Enterprise only) is the default model for new and running sessions. It takes a model ID or a model line, provided the organization can use it with Claude Tag:

```json
{"settings": {"model": "opus"}}
```

Validation happens only when the value is written. If the model changes later, responses still return what was stored.